An investment banking analyst sees "Q2" in a company's results headline and assumes it means April through June. A colleague asks whether he has checked which months that company's year actually runs.

The earnings-analysis skill's workflow, in the earnings-reviewer plugin of Anthropic's anthropics/financial-services repository, includes this check. After identifying the latest quarter through search, Claude is told to understand the company's fiscal calendar so that the quarter is interpreted correctly.

For a calendar-year (CY) company, Q1=Jan-Mar, Q2=Apr-Jun, Q3=Jul-Sep and Q4=Oct-Dec, so the analyst's assumption would hold. Companies with other fiscal year-ends map quarters to different months; the workflow lists Nike, Apple and Walmart as examples. Many companies state their fiscal year in the earnings release header, and if needed Claude can search for:

```
[company] fiscal year calendar
```